**Checking whether an add-in is behind the slowdown**

Planners at a logistics company complain that Excel drags whenever Claude for M365 works on their scheduling workbook. Their systems administrator has been asking them to describe each slowdown by email, but he wants a recorded sign that an add-in used heavy processing or hit an error.

The Office Telemetry Log on Windows can list both kinds of event. Its add-in events include "Add-in used too much CPU" and "Add-in encountered runtime error". The administrator looks for either one near the time a planner reported trouble. One condition applies: the log records events only after the `EnableLogging` policy is turned on. With the policy on, he opens `%LOCALAPPDATA%\Microsoft\Office\16.0\Telemetry`. To see what Claude was doing when the problem started, he asks the planner to select More options in the Claude pane, then Download Transcript.